Every resource of the Claude API can be reached from a terminal through one program, which assigns a subcommand to each resource. Someone who wants the Messages API types the subcommand for messages and the action to take, as in `ant messages create`. The first word of that command is the program's name: `ant`, the CLI that Anthropic provides for the Claude API.